The comment on a Security posture attestation is a written answer. An attestation records how an organization stands on a security control, and while someone is attesting, the Security posture page in claude.ai can ask that person a question. The answer that gets saved with the attestation is its comment. Anthropic stores the comment as one of the attestation's two parts, the other being its fields.